**Claude's tab group in Claude in Chrome**

Claude's tab group is where dashboard tabs go when Claude in Chrome needs to pull metrics from several tools. The user drags Amplitude, Mixpanel and any other dashboards into the group, and a green banner confirms that Claude can access all of them. From then on, Claude reads across every tool simultaneously, with no manual switching. The extension is available to all paid plan users.